# Worked example: tracing three commands on one Mac

A security reviewer wants to know where commands execute during a Code session in Claude Desktop on Claude for Government. The test device runs macOS with Claude Desktop 4.23118.0.

**Command one: an ordinary shell command.** The reviewer first looks for it in the local virtual machine that Cowork uses, and it is not there. Code sessions rely on Claude Code built into the desktop application and run on the workstation itself. The command executes on macOS under the user's own account, inside an operating-system-level sandbox.

**Command two: `git commit`, which the user exempted with `sandbox.excludedCommands`.** This one runs outside the sandbox. The reviewer records a risk, because an earlier sandboxed command could have changed a hook script kept in the working tree, or another file that git runs during a commit. The exempted commit would run that code unsandboxed.

**Command three: a command typed into the Code tab's terminal.** Claude's terminal tools type into the user's own shell, which on Windows is PowerShell. Such commands run as the user outside any sandbox, and the app asks the user to approve each one by default. On this Mac the tools are not offered in the local session. On macOS and Linux, version 4.23118.0 or later provides them in local sessions only where neither **Allowed network hosts** nor **Allowed workspace folders** restricts access, and this organization's Config page restricts both. An administrator who wants the tools off regardless of those two settings can use the **Terminal panel tools** card on the Config page.